**Which agent reviews pull requests automatically?**

When a team wants each GitHub pull request reviewed automatically, the Claude Ship agent for that job is Code Review. Counting approvals and reporting who still has to sign off belongs to a separate agent, Claude Approvals (public beta, Team and Enterprise plans), which follows rules written in `.claude/approvals.yml`. Teams that run both should know that automatic reviews normally stop on pull requests whose changed files are each under a directory with an Approvals policy file, except where a rule for those files lists `claude/code_review`.